# Routines in Claude Tag

Most requests to Claude Tag are typed once and answered once: someone mentions `@Claude` in a Slack channel and gets a result. Claude Tag also takes standing work, which is called a routine. A routine is a job that runs on a schedule, and typical ones watch a channel, follow a pull request, or post status updates. Any channel that Claude is in can be the starting point for one.

The channel you pick matters. You set a routine up in the channel where it should run, and the routine then uses that channel's connections. Its permissions are the same as those of a request typed in that channel.

A scheduled job takes a single message that states both the schedule and the work:

```text
@Claude every weekday at 9am, read the open threads in this channel, check the tickets and pull requests linked in them, and post a one-line status per item. Skip anything with a ✅ reaction.
```

The schedule here is "every weekday at 9am", and the rest describes what Claude reads and what it writes. "A one-line status per item" names the output format, which keeps a recurring post easy to scan.

Frequency has a ceiling. Once an hour is the most often a scheduled job can run, and Claude declines any schedule that is tighter than that.

When the routine was created at the channel's top level, meaning outside any thread, each run usually begins with a short top-level message from Claude that announces it. The work itself then happens in the thread under that announcement.